`plugin_name_taken` is the `error_code` that Create Plugin (`POST /v1/organizations/plugins`) returns, with HTTP status 409, when the new Plugin's `name` is already taken in the target marketplace. The Claude Plugins API, which serves Claude Enterprise organizations, requires a Plugin's name to be unique within its marketplace. If an existing Plugin holds the name, the error gives that Plugin's ID in `details.plugin_id`.